**Three ways to comment the body of a slash command**

Three kinds of HTML comment can document a Claude Code slash command from inside its body. A comment can label a part of a complex command, as in `<!-- SECTION 1: VALIDATION -->`. It can sit beside a step and give the reason for it. It can also flag the place where the command waits for the user, as in `<!-- DECISION POINT: User confirms configuration -->`. The plugin-dev command-development skill's documentation-patterns reference names these, in order, commented sections, inline explanations and decision point documentation.